`schedule.cron.upcoming_runs_at` is a read-only List of String on the Anthropic Terraform provider's `anthropic_beta_deployment` resource. It holds up to 5 timestamps of upcoming cron occurrences for the deployment's schedule. The list is non-empty for both active and paused deployments, and for a paused one it reflects what the schedule would do if unpaused. Once the deployment is archived, meaning `archived_at` is set, the list is empty.